An artifact that opens in Claude Desktop on 3P (third-party mode) but whose requests to Claude fail shows the behavior of `artifactsClaudeEnabled` turned off. This boolean, named "Allow Claude in artifacts" and supported from version 19.9903.0, reaches all live artifacts (interactive pages) on a device, plus any other artifact whose page itself asks Claude. An administrator who wants live artifacts stopped entirely uses `liveArtifactsEnabled` instead.